**408, 409, 429 and 5xx: retried statuses in the Anthropic Java SDK**

These HTTP statuses trigger an automatic retry in the Anthropic Java SDK:

* 408 Request Timeout
* 409 Conflict
* 429 Too Many Requests
* 5xx server errors

Connection errors and timeouts are retried as well. An exception applies when the Claude API response includes an `x-should-retry` header: its value, `true` or `false`, is followed in place of the status. By default, a request gets up to two retries.